To see its fast mode rate limits, an organization can open the Rate limits page in the Claude Console, and code can read the current status from Claude API responses. The per-minute maximums arrive in `anthropic-fast-output-tokens-limit` and `anthropic-fast-input-tokens-limit`. Tokens still available appear in `anthropic-fast-output-tokens-remaining` and `anthropic-fast-input-tokens-remaining`. The moments when each limit resets are carried by `anthropic-fast-output-tokens-reset` and `anthropic-fast-input-tokens-reset`.